The pilot went well. One laptop at the housing authority now signs in to Claude for Government, and Mei, who manages endpoints, has three hundred more to go. Her fallback plan is to retype the values into her management console from screenshots.

Claude Desktop can produce the files for her. On the pilot machine, she reopens the configuration window where the bootstrap address was entered. The bootstrap address is the value that points the app at Claude for Government, and the window is Configure Third-Party Inference, in the Developer menu, with Developer Mode turned on from the Help menu. There she uses Export, which makes files for her device management system.

For the fleet, the required values go out as device policy, in a configuration profile on macOS and in machine policy on Windows. They should be delivered before the app.